# Worked example: first day of a Claude apps gateway rollout in an EU region

Maren has deployed Claude apps gateway on ECS Fargate with Amazon Bedrock as its upstream, and she tests it from Claude Code.

Her first `/login` fails: `Gateway hosts must be on your organization's private network; <host> resolves to the public (or unrecognized) address <ip>`. Her internal load balancer is dual-stack and publishes public-range AAAA records, and one public address is enough to fail the private-network check. She recreates it with `--ip-address-type ipv4`. An internal-only DNS name without a public AAAA record would also have passed.

Signed in, she gets `403 AccessDeniedException`. The account has never submitted Anthropic's one-time use case form, so she does that in the Bedrock console's Model catalog. She waits a few minutes before retrying, because a just-submitted form and the automatic AWS Marketplace subscription begun by an account's first invoke can both still produce a 403.

Next comes `model <id> is not available on bedrock`, with `runs only through an inference profile here` in the gateway log. A gateway before v2.1.295 would log AWS's refusal, containing `with on-demand throughput`. The gateway sent a bare foundation-model ID that her region doesn't serve on demand, so under `models:` she maps the model to the `eu.` cross-region inference profile ID.

Finally she wants usage per developer. Client telemetry is off by default, so she configures `telemetry.forward_to` along with `listen.public_url` and warns the team that each interactive client will show a security approval dialog for the pushed settings. No machine needs its own OTEL setup, and sessions signed in through `/login` stamp OpenTelemetry exports with `user.id`, `user.email`, and `user.groups` from the identity provider.